A used refresh token that arrives more than 30 seconds after its first use ends a customer's connection in Claude Platform Linked billing (beta), so the refresh path must make late sends impossible. Persist each new refresh token first, and only then use the access token that came with it. Switch off automatic retries on the refresh call, both in your HTTP client and in proxies. Finally, refresh from a single service, one refresh per customer at a time. Replicas achieve this with a shared lock that covers everything from reading the stored tokens to storing the new ones.